**Q: A program on one of our Claude API user profiles came back as `null`. That means the customer simply isn't in that program, yes?**

Not necessarily, because that is only one of three causes. The `UserProfilePrograms` object gives a profile's standing in each program, a set of capabilities or exemptions that Anthropic approves for the entity. A program reads `null` when:

- the profile has no status in it,
- the caller's organization is not entitled to read programs, or
- the response does not report that program.

Retrieving the profile reports every program, so this call rules out the third cause:

```
GET /v1/user_profiles/{user_profile_id}
```

If the program is still `null` in that response, either the profile has no status in it or your organization is not entitled to read programs.